# Building a chat transcript view for MCP tool calls

Users of a chat interface often want to see which external tool ran and what it returned. With the MCP connector (beta), the Claude Messages API calls remote Model Context Protocol (MCP) servers and reports both halves in one response.

An `mcp_tool_use` block is the call: `id` (such as `mcptoolu_014Q35RayjACSWkSj4X2yov1`), `name` (`echo`), `server_name` (`example-mcp`) and `input` (`{"param1": "value1", "param2": "value2"}`). An `mcp_tool_result` block is the output: `tool_use_id` matching that `id`, `is_error`, and `content`, such as `[{"type": "text", "text": "Hello"}]`.

This Python function works on the response's `content` array as parsed JSON:

```python
def render(content):
    for block in content:
        if block["type"] == "mcp_tool_use":
            print("call", block["id"], block["server_name"], block["name"], block["input"])
        elif block["type"] == "mcp_tool_result":
            status = "failed" if block["is_error"] else "ok"
            for part in block["content"]:
                if part["type"] == "text":
                    print(status, block["tool_use_id"], part["text"])
                elif part["type"] == "image":
                    print(status, block["tool_use_id"], part["source"]["media_type"])
```

Which blocks reach the function depends on the one MCP beta header you send:

| Header | Leading `mcp_tool_listing` blocks (pinning) | `image` parts in results |
| --- | --- | --- |
| `mcp-client-2025-11-20` | No | No |
| `mcp-client-2026-09-15` | Yes | No |
| `mcp-client-2026-11-21` | Yes | Yes, except images the API leaves out |

A listing block records a server's tools and appears when the API asks that server for them. The loop branches on `type`, so it skips listings. If you enable images, connect only servers you trust: an image reaches Claude before your code sees it and can hold text meant to steer Claude.